A developer maintaining her company's finance tooling needs to know which credentials a particular exchange asks for when it is connected to Tres Finance. The tres-wallets-upload skill in the TRES Finance plugin for Claude Code looks this up in step EX-2, once the user has selected an exchange, by running a GraphQL query:

```graphql
query ExchangeRequiredFields {
  exchangeRequiredFields {
    requiredFields(exchangeName: "<exchange_id_lowercase>") {
      name
      type
      description
      mapping
    }
  }
}
```

The argument needs care. `exchangeName` takes the exchange's `id` value in lowercase, as returned with the validated exchange list, so an exchange whose `id` is `binance_exchange` is queried with exactly that string. Each required field comes back with `name`, `type`, `description` and `mapping`. If `exchangeRequiredFields` returns empty, the skill has Claude tell the user that the exchange may need manual setup and link to the integration guide.